Before quoting a client for a meeting assistant built on Zoom, a project lead named Ines wants to know which promises she should not make. The client imagines full control of Zoom's AI side panel, instant recaps and live text from day one.

The partner-built Zoom plugin in anthropics/knowledge-work-plugins lists limitations of integrating with Zoom AI Companion in its AI Companion Integration guide. Most AI Companion panel features are not available via API, and the guide rates panel access as limited to archives. Some endpoints require an admin role. Summaries and transcripts take processing time and are not ready the moment a meeting ends. Real-time access through RTMS, the SDK for live transcript streaming, requires Zoom's approval.

Ines therefore scopes the panel work to archives, asks for admin access, allows for a delay before recaps and makes live text depend on that approval.